The Zoom Meeting SDK signature, in the Pattern 3 (REST API + Meeting SDK) example of the partner-built Zoom plugin from anthropics/knowledge-work-plugins, is a JWT whose header is `{ alg: 'HS256', typ: 'JWT' }`. The backend produces it with `KJUR.jws.JWS.sign` from the `jsrsasign` library, using the `ZOOM_SDK_SECRET` environment variable as the signing key. Here `payload` is the object of signature claims.

```javascript
const KJUR = require('jsrsasign');

const header = { alg: 'HS256', typ: 'JWT' };

return KJUR.jws.JWS.sign(
  'HS256',
  JSON.stringify(header),
  JSON.stringify(payload),
  process.env.ZOOM_SDK_SECRET
);
```